A developer's eval script for a Claude-powered essay feedback tool multiplies tokens by a hard-coded price. After switching models, the reported cost uses the old rate, and it never included the second model that grades the feedback.

In the `/claude-api build-eval` design, the runner does not compute cost. It records `model` and `usage` on each `results.jsonl` row, and `cost_usd` is derived from `model` × `usage`. When `judge_model` and `judge_usage` are present, their product is added. The full report viewer does the derivation when it is on disk, and otherwise it is worked out at reporting time.

Because `model` comes from the response, a model swap cannot carry a stale rate, and a swap that did not take is visible. Recording the judge fields matters too: without them, up to half the real cost of a model-graded eval is invisible.